Wanting to publish a session summary as a web page, Raj, a data engineer, adds `"enableArtifact": true` to his `~/.claude/settings.json`. Claude Code still doesn't offer the tool.

The Artifact tool publishes session output as a private web page on claude.ai, and its setting works in one direction only. Every Claude Code settings file can turn the tool off, and none can turn it back on. Writing `true` is the same as leaving the key unset. It never overrides any of these:

* an `"enableArtifact": false` in another settings file
* the `CLAUDE_CODE_DISABLE_ARTIFACT` environment variable
* the organization's admin setting

So Raj has to find which source is turning the tool off, for example a project file containing this:

```json
{
  "enableArtifact": false
}
```